Devin, the AI software engineer made by Cognition, is meant to let a human operate in terms of higher-level decisions and trade-offs without thinking about every little detail in the code, according to CEO Scott Wu. He gave Anthropic an example of the experience. After being told to fix a bug, Devin will send the pull request (PR) together with a screen video recording that shows it clicked through itself to make sure the fix works.